Developers on Marek's support-engineering team spend their days copying ticket descriptions and error logs into Claude Code by hand. A few have rigged up their own connections, each slightly different, and the rest have none.

MCP is the way to give Claude Code more information of this kind, for example by connecting it to ticket management systems or error logs. The connections are configured as MCP servers.

For an organization, the recommended arrangement is centralized. One team configures the MCP servers and checks a `.mcp.json` configuration file into the codebase, so that all users benefit from the work. Marek asks the platform team to own the ticket and log integrations and commit the `.mcp.json` to the repository, which replaces the scattered personal setups with one shared configuration.